**Q: Isn't pass rate the only number that matters in an eval? I was going to report just that for each Claude configuration we tested.**

Pass rate on its own rarely answers what people want to know, which is some form of "what quality can I get, at what cost and latency?" A configuration with the top pass rate may also be the slowest or most expensive, and a quality-only table leaves that unstated.

Report cost and latency next to quality for each variant, meaning each model, prompt or configuration you compared. Lead with absolute numbers, and put any relative comparison after them. Laid out that way, a reader can see the quality-versus-cost and quality-versus-latency trade-offs directly and choose the variant that suits the application.